A processing activity can reach PIA REQUIRED, meaning a privacy impact assessment is needed, even when research finds no mandatory trigger. In Anthropic's claude-for-legal privacy-legal plugin, a single warning sign causes this escalation, which stops short of DPIA MANDATORY and is flagged in the output. The signs are children's data, data that could enable discrimination, unexpected processing from the user's view, datasets combined though collected separately, new technology or a novel use of existing technology, and tracking-based ad-tech such as lookalike audiences or cross-context behavioral advertising. The use-case-triage skill calls them strong indicators.